SCIM directory sync with group mappings enabled takes ownership of each member's role in a Claude Enterprise organization. This matters for the "Custom" role, which a member needs before custom roles affect them. A member who was set to "Custom" before group mappings were enabled reverts to their mapped role on the next full sync. The exception is a member who is in an IdP (identity provider) group mapped to "Custom."